**If I turn on `allowAllClaudeAiMcps`, do I lose the ability to block individual connectors? And do plugin servers come back?**

No on both counts. `allowAllClaudeAiMcps` is the managed setting that lets claude.ai connectors load while `managed-mcp.json`, Claude Code's exclusive-control MCP file, is deployed. Once it's enabled, Claude Code loads the same connectors it would have loaded with no such file present.

Your allowlists and denylists continue to filter those connectors, so a `deniedMcpServers` entry still blocks a particular one. The setting's reach is also narrow: it touches only the claude.ai connectors that Claude Code fetches itself. MCP servers that come from plugins remain suppressed.